The Verification Portal is where a company accepts Anthropic's Platform Zero Data Retention terms. If the company has Legacy ZDR (zero data retention), acceptance gives its workspaces access with ZDR to the Claude models that the terms cover. The reach is broad: once on, access includes every workspace without 30-day retention in the organization that serves the company's customers ("end customers"), and the Default Workspace is one of them. Set up the workspace for ineligible end customers before sending their requests to these models.